**If I connect the Shortcut plugin, Claude gets to see and edit our whole workspace like an admin, doesn't it?**

Not unless your own account has that reach. The Shortcut plugin's listing in the Claude marketplace states that "Claude works with your own Shortcut account and permissions, so it sees and changes only what you can." The limit covers both viewing and editing. Anything in Shortcut that is hidden from your account is hidden from Claude as well, and anything you lack permission to modify is something Claude cannot modify on your behalf.